# Reading and Changing Project Tags in the Claude API: A Comparison

The beta organization endpoints of the Claude API include two operations for a project's tags, which are values stored under keys. One operation reads the tags and the other changes them. Both use the same path, in which `{claude_project_id}` stands for the ID of the project concerned:

```
/v1/organizations/apps/projects/{claude_project_id}/tags
```

Because the path is shared, the HTTP method determines which operation runs.

| | Get Project Tags | Update Project Tags |
|---|---|---|
| HTTP method | GET | POST |
| Purpose | Retrieves a project's tags | Sets or removes a project's tags |
| Path | `/v1/organizations/apps/projects/{claude_project_id}/tags` | `/v1/organizations/apps/projects/{claude_project_id}/tags` |

**Get Project Tags** is the operation to choose when you want to know which tags a project carries. A GET request to the path retrieves them.

**Update Project Tags** covers two kinds of change, setting tags and removing them, and both are made with POST. The update works as a merge: the changes in the request are combined with the tags that the project already has. A key that the request does not name keeps its value. An update that names one key therefore leaves every other key as it was, and leaving a key out of the request does not remove that tag.

Written out as request lines, the two operations differ only in their first word:

```
GET  /v1/organizations/apps/projects/{claude_project_id}/tags
POST /v1/organizations/apps/projects/{claude_project_id}/tags
```